After a participant develops dizziness, the lead doctor at a study site cannot tell whether the treatment or a recent cold caused it, and he must still record a judgment. Anthropic's clinical-trial-protocol skill, in the life-sciences repository, gives protocols a 5-point attribution scale for an adverse event's relationship to the study intervention: Not Related, Unlikely, Possible, Probable and Definite. "Possible" means a reasonable temporal relationship with other factors possible; "Probable" means likely related, with alternatives less likely. The investigator assesses each event and documents the rationale, and when uncertain uses "Possible" or "Probable." For reporting, Possible, Probable and Definite count as related, while Not Related and Unlikely count as unrelated. By choosing "Possible" and writing down his reasoning, the doctor has the dizziness counted as related.